Which model should a fitness coaching app pick if it must think hard about a twelve-week training plan and then go lighter on daily check-ins in the same thread? The developer has narrowed the choice to Claude Fable 5, Claude Sonnet 5.5 and Claude Haiku 5.5.

The capability in question is per-message effort, a beta feature that changes the effort level mid-conversation through a system message. These model IDs support it:

- `claude-fable-5-2` and `claude-fable-5-1`
- `claude-mythos-5-2` and `claude-mythos-5-1`
- `claude-opus-5-6`, `claude-opus-5-5` and `claude-opus-5`
- `claude-sonnet-5-6` and `claude-sonnet-5-5`
- `claude-haiku-5-5`

Claude Sonnet 5.5 and Claude Haiku 5.5 qualify. Claude Fable 5 does not, and a change sent to it returns a 400 error. Requests carry the `mid-conversation-output-config-2026-07-01` beta header, and each cloud platform offers its own subset of these models.